**Q: I use Claude every day but have no idea how these models actually work. Does Anthropic have anything structured for learning that?**

Yes. Claude Academy has a collection called "How AI works" (academy.claude.com/collections/how-ai-works), which teaches how AI models work. It is organized into three parts:

1. **Learning the basics** covers what happens when you talk to AI, whether you can trust what it tells you, and what it knows about you.
2. **Capabilities and limitations** covers what large language models can and cannot do, the 4 properties of AI, hallucination, sycophancy, and bias.
3. **Going deeper** covers tokens, the unit in which Claude usage is measured, and how context affects Claude's performance and cost.